**The same command against the same files, twice**

A file-deleting call that was cut off by a pause may execute a second time, against the same `/workspace`, after the session receives another message. That is how repeated calls behave on a self-hosted Claude Managed Agents server. Ruling the repeat out means accepting a permanent step that also puts the files at risk, since the stack's next check can come at once and the session can lose `/workspace` then. That step is archiving the session.